**I read that Claude hit over 90% accuracy on text-to-SQL at Snowflake. Was that measured on a public benchmark?**

No. Anthropic's case study on Snowflake reports that, with Claude, Snowflake enables greater than 90% accuracy on complex text-to-SQL tasks, and it states that the figure is based on internal benchmarks. Text-to-SQL means turning a question written in natural language into a SQL query that a database can run. When you cite the number, keep both qualifiers attached: it covers complex text-to-SQL tasks, and it comes from internal benchmarks.